A head of compliance has a few minutes each time an update arrives. He wants to learn quickly how large the backlog of policy shortfalls is, how stale it has become, and whether a deadline has slipped.

In the regulatory-legal plugin of Anthropic's claude-for-legal repository, the reg-change-monitor agent's digest carries this information. It includes the gap count and the age of the oldest open gap, where a gap is a tracked shortfall between a policy and a regulation. If anything goes overdue, it is placed at the top of the digest.

The agent also runs the due-date reminder check and sends any outstanding Slack notifications to gap owners. Those messages fall under the gap-surfacer skill's per-send confirmation rule: the user is shown what will be sent and to whom, and must give an explicit yes. The rule allows no exceptions for messages on a cadence or in a batch.